Token counts and an estimated cost for a request show up in a Claude apps gateway's audit stream when the operator logs spend by group using `admin.billing_group_tag`; the event that holds them is `spend.metered`. A different question, which filter fired, is answered by a record that identifies the filter without including the matched text. That second record is the `guardrail.trace` event.